**Q: Oops, I put a cache breakpoint on the wrong message early in a thread. Is there a way to take it back?**

Not within that thread. On a message thread (Messages API beta, header `message-threads-2026-08-12`, where the server keeps the conversation and later requests send only new messages), a `cache_control` breakpoint can't be moved or removed once sent.

To change the layout, replay: edit your own copy of the conversation and send all of it in a new request with `"thread": {"type": "create"}`. Whenever you replay a conversation in which you placed breakpoints on message blocks yourself, strip them from the earlier messages and keep one on the last block. A request with `thread` allows at most 4 breakpoints, counting the top-level one, and a fifth returns a 400 `thread_unsupported_request`.